**Choosing a skill by the material in hand: LinkedIn Posts Skills - Automations.app**

The Claude marketplace on claude.com lists a plugin called LinkedIn Posts Skills - Automations.app. Its 12 skills all concern organic (unpaid) LinkedIn posts, and together they span editorial planning, thought leadership, tutorials, case studies, launches, carousels, media, polls and analytics. One way to pick among three of its drafting skills is to ask what the post will be built from.

**You know how to do a task and want to teach it.** Use `linkedin-educational-howto-post`. According to the listing, it drafts a practical educational post limited to one professional task. The steps are to be accurate, and the post includes a reproducible example, one that a reader could repeat.

**You have results from real work.** Use `linkedin-evidence-case-study-post`, which drafts a truthful case study or results post. It works from permission-cleared evidence. The draft carries a baseline (the starting point that results are compared with), a denominator (the total that a figure is counted against) and a bounded conclusion (one that stays within stated limits).

**You found something that someone else published.** Use `linkedin-link-commentary-post`. It drafts commentary on a real article, resource or news item. The skill keeps the facts reported in the linked item distinct from the author's own analysis, and it verifies the destination of the link.

In short, a procedure points to the how-to skill, cleared evidence of outcomes points to the case study skill, and an existing publication points to the link commentary skill.